**Measuring notification fan-out with the MCP Inspector**

An MCP server that supports resource subscriptions sends `notifications/resources/updated` to every subscribed session when a resource changes. Request latency does not reveal what that fan-out costs the server or how long each subscriber waits. The MCP Inspector's load tester covers this with `--load-subscribe <uri>`, which opens `--load-subscribers` sessions (one by default), subscribes each to the resource, and measures the notifications instead of the requests.

A run is either triggered or passive. A *triggered* run names a tool or a scenario (a weighted mix of tools, resources and prompts), and each successful call is expected to update the resource once. The Inspector has to match every notification to the call that caused it, so triggers run one at a time and `--load-concurrency` must be `1`. Delivery latency is counted from the start of that call.

```bash
mcp-inspector --cli https://example.com/mcp --method tools/call \
  --tool-name update_doc --tool-arg id=1 --load --load-requests 100 \
  --load-subscribe docs://1 --load-subscribers 50
```

A *passive* run names no tool and calls nothing. It listens to the server's own updates for `--load-duration`, and the clock for each update starts when the first subscriber receives it. The result is the spread of the fan-out rather than its absolute cost.

```bash
mcp-inspector --cli https://example.com/mcp --method tools/call --load \
  --load-subscribe feed://live --load-subscribers 50 --load-duration 30
```

When either kind of run ends, subscribers have `--load-subscribe-wait` seconds (default `2`) to catch up, and anything still undelivered is missed. The summary's `fanout` block holds `updates`, the number expected per subscriber, along with `delivered`, `missed`, `sessionsMissed`, `unexpected` and `deliveryMs`. Setup costs appear as `connectMs` and `subscribeMs`.